Anthropic's Small Business plugin for Claude has two groups of eight skills each. Sales & leads contains call-list, crm-autopilot, grow-pipeline, lead-finder, lead-triage, outreach-composer, reactivate and speed-to-lead. Marketing contains ad-manager, canva-creator, content-strategy, growth-pulse, marketing-monday, review-reputation, seo-ai-visibility and social-content-engine. Both groups count toward the plugin's total of 44 skills.